Tomás has one afternoon to make his agency's sign-off rules react to automated review results. He assumes he has to write a model prompt and a definition file first.

For that goal he doesn't. Claude Approvals, which is in public beta for Team and Enterprise organizations, comes with two prebuilt classifiers from Anthropic. A classifier answers a question about a pull request so that an approval rule can depend on the answer. `claude/code_review` tells a rule whether Code Review passed, answering `pass` or `fail`. `claude/diff` tells a rule how much a pull request changed since an approval or an earlier answer, answering `trivial`, `same_intent`, or `different`. It is read in a condition under `reuse`, which says what continues to count after a push.

To use either one, Tomás writes its name in a condition in one of the rules of `.claude/approvals.yml`, for example:

```yaml
if: "claude/code_review = pass"
```